A customer support lead sees the same confusing screen generate complaints every week. He knows what should change, but he has never learned a programming language and has never opened a developer's editor. "The Claude Code guide for startups" (August 20, 2026) addresses his position in its first principle, "Everyone ships."

The principle holds that agentic coding lowers the barrier to entry, so the person who understands the problem can ship the first version of the fix. According to the guide, Claude Code lets people create functional features without being fluent in a coding language or knowing how to use an IDE, the editing environment that developers work in. For the support lead, this means his knowledge of the complaint is the qualification that counts, and he can use Claude Code to build the first version himself.